**`earlier_results` in `claude -p` JSON output**

`earlier_results` is part of the JSON that Claude Code produces when `claude -p` is run with `--output-format json`. Version 2.1.353 added it on December 18, 2026. It holds the answers of earlier turns, and it applies in one circumstance: when background work starts another turn. The flags that produce this output are:

```bash
claude -p --output-format json
```